**Should our Activity Feed requests go to `api.anthropic.com` if we're on Claude Platform on AWS?**

*I copied a Compliance API cURL example, then realized I had nothing to put in its key variable.*

No. That example is meant for organizations that hold a Compliance Access Key or an Admin API key, and Claude Platform on AWS organizations create neither for the Compliance API. Use the platform's own base URL and credentials instead. That route covers two tasks: reading the Activity Feed, which is the list of activity events at `GET /v1/compliance/activities`, and calling the Safety Cases API.

One part of the example carries over: the `anthropic-version` header, with a value such as `2026-10-21`, belongs on every Compliance API request.